**Q: I was under the impression that any Claude Managed Agents session accepts `user.tool_result`, and that I should execute every tool call I see. Correct?**

Neither part holds. In the Managed Agents beta, `user.tool_result` supplies the result of an agent-toolset tool execution, and it is valid only on `self_hosted` environments. There, sandbox-routed tools are executed by the client rather than the server, so your code runs the call and reports back through the Claude API's `POST /v1/sessions/{session_id}/events`.

Check permission before executing anything. Run a call only if the `evaluated_permission` on its `agent.tool_use` event is `allow`, or after a `user.tool_confirmation` event has allowed it. Custom tools report through a different event, `user.custom_tool_result`.